Answering a Safety Case from storage means putting a valid JSON file, named for the case ID, at the path your provider requires. A Google Cloud Storage bucket that was set up with the Claude Console's Terraform file puts the organization ID first: `<organization ID>/review-responses/<case_id>.json`. Amazon S3 has no such prefix and uses `review-responses/<case_id>.json`. A file that breaks the validity rules doesn't count. In the Enterprise Frontier Safeguards beta this is called a response file, and it belongs in the same bucket as your Safety Cases.